The `auth.issuers` setting lists sign-in issuers for self-hosted Claude Managed Agents, and its pre-upgrade value is unsafe to reuse in a rollback. Replace it in the old configuration files with the current value; if you don't, one person might be able to pass as another. Deployments that use workload authorization grants have an additional hazard. Rolling back can lose the grants' credentials or revive access that you removed, so read the separate rollback rules for grants before continuing.